**SSH Code sessions in the Claude Desktop migration to Claude Enterprise**

A Code session on an SSH host migrates only if Claude Code on the local computer trusts the matching folder in the user's home folder. For `/home/alice/work/repo` on the host, the match is `~/work/repo` locally. Once migrated, it is a session on this computer, not on the host. Some never migrate, even with a trusted match: on a Mac, sessions in host folders under `/home`; and on any computer, sessions that continued an earlier host conversation with `/resume`, plus sessions forked from them. Unmigrated sessions stay in the cloud provider app's data and on the host.